For months, a city parking-permit portal has pasted its record layout into the user message, followed by "answer in this format." Its developer asks whether the Claude Messages API has a proper slot for the layout.

It does. Structured outputs make Claude's response follow a JSON schema, and the schema travels in `output_config.format`. That object has two fields: `"type"`, set to `"json_schema"`, and `"schema"`, which holds the JSON schema itself. `output_config` belongs at the top level of the request body, alongside `model`, `max_tokens` and `messages`, not inside a message.

```json
{
  "model": "claude-opus-5-6",
  "max_tokens": 1024,
  "messages": [{"role": "user", "content": "Need a Zone B permit for plate KLM-204."}],
  "output_config": {
    "format": {
      "type": "json_schema",
      "schema": {
        "type": "object",
        "properties": {"zone": {"type": "string"}, "plate": {"type": "string"}},
        "required": ["zone", "plate"],
        "additionalProperties": false
      }
    }
  }
}
```

Every object in the schema needs `additionalProperties: false`, and unsupported schema features return a 400 error.